**From what I remember, the default workspace is invisible to Claude Platform's workspace endpoints. Still true?**

It isn't. The default workspace has a `wrkspc_` ID like any other workspace, and both the Get Workspace and Update Workspace endpoints accept that ID. One restriction applies to updates: Update Workspace rejects a new name for the default workspace, which cannot be renamed.

The impression of invisibility may come from List Workspaces, which leaves the default workspace out unless you ask for it. To have it included in the results, pass this parameter:

```
include_default=true
```

Without `include_default=true`, a listing of your organization's workspaces won't contain the default one.